**Claude Console roles**

The Claude Console controls access through a role-based system with six distinct roles: User, Claude Code User, Limited Developer, Developer, Billing, and Admin. Every role carries its own specific permissions and capabilities, so what a team member can see or do depends on the role assigned. The roles are designed to help teams manage their API access securely.